Right after a deploy, a wind-farm maintenance logger crashes at startup, and its stream-reading code has a branch that collects per-call statistics from Amazon Bedrock. Both matters trace to the `anthropic` Python SDK 1.x.

`AnthropicBedrock()` and `AsyncAnthropicBedrock()` once warned and fell back to `us-east-1` without a configured region; they now raise `ValueError` at construction. The lookup order is `aws_region=`, then `AWS_REGION` / `AWS_DEFAULT_REGION`, then the region of the boto3 session or `aws_profile`. Supply the real region and never guess one. Hardcode `"us-east-1"` only if the owner confirms the old default was in use.

```python
client = AnthropicBedrock(aws_region=confirmed_region)
```

Bedrock streams also skip event types the SDK does not know; the only known case is the `amazon-bedrock-invocationMetrics` frame. Filters for it can be deleted, while code that consumed it loses those metrics, and the SDK asks such users to open an issue.